**Q: A user's Claude Desktop install on Windows shows "Installation failed: AddPackage failed with HRESULT 0x80073CF6". Safe to just rerun the installer?**

Not without a warning to the user. An earlier Claude install or update didn't finish cleanly and left the package partially registered, so Windows can't register the new one. In this state, the installer's automatic repair removes the previous package's local app data: app settings, the saved sign-in, and any files saved only inside Cowork. Chat history and files in the user's own folders are unaffected.

1. Restart the device, which often completes a pending removal.
2. Run the current installer elevated.
3. If the same error returns, contact Support and include `ClaudeSetup.log` from the user's Temp folder. IT must then recover the device in system context, using steps from Support.